**Our IT team deployed a managed MCP file, and now Claude in Chrome won't work in my Claude Code terminal sessions. Is there a switch for that?**

There is. A deployed `managed-mcp.json`, the file an organization uses to control MCP servers, blocks the built-in Claude in Chrome server in terminal sessions by default. The Claude Code setting that lifts this block is `allowClaudeInChromeWithManagedMcp`, a Boolean whose default is `false`. Your administrator has to turn it on in the device's own managed settings:

```json
{
  "allowClaudeInChromeWithManagedMcp": true
}
```

With the value `true`, Claude in Chrome can run next to the deployed `managed-mcp.json`. The key needs Claude Code v2.1.282 or later, so check your version as well. A `deniedMcpServers` entry for `claude-in-chrome` would still block the server in terminal sessions.